Which resource does a given notification concern? In Claude Managed Agents webhooks the answer sits in a field named for the kind of resource, so a Python handler checks the event type before reading an ID from `data = event.data`. When a session goes idle (`session.status_idled`), the ID is in `data.session_id`. When a vault credential fails to refresh (`vault_credential.refresh_failed`), the ID to include in an on-call alert is in `data.vault_credential_id`. The generic `data.id` field is deprecated.